Request-result messages

Request-result messages are one of the two main message categories in the Model Context Protocol (MCP), the other being notifications. They always come in pairs. The sender issues a request and expects to get a result back. A typical case is a Call Tool Request from an MCP client, which the server answers with a Call Tool Result containing the tool's output.